# Diagnosing an HTTP 403 when adding a Claude Tag network rule

An HTTP 403 response to `POST /v1/organizations/claude_tag/bundles/{bundle_id}/domains` has several possible causes, so the status needs to be read together with `error.details.error_code` in the body. For this beta Claude API endpoint, named Create Bundle Domain, the specific 403 codes are `remote_sessions_not_enabled`, `organization_level_scoped_api_key_required`, `compliance_configuration_restricted`, `claude_tag_writes_not_enabled` and `api_key_scope_missing`. Error handling should not stop at those five, since a call that creates a network rule for a Claude Tag Bundle may fail with any of the Claude API's general HTTP errors too.